A developer whose AI security server must judge a message with an attachment has extracted text to work with, and no raw bytes of the file or image. Alongside it come the message text and any tool calls with their results, while system prompts are always absent. These limits describe prompt and tool call frames, the payloads that Inference hooks send to a Claude Enterprise organization's server for an allow or deny verdict.